`scripts/bundle-artifact.sh` is the bundling script of the web-artifacts-builder skill in Anthropic's anthropics/skills repository. It turns the React app into a single HTML file:

```bash
bash scripts/bundle-artifact.sh
```

The output is `bundle.html`, a self-contained artifact in which all JavaScript, CSS and dependencies are inlined. That file can be shared directly in Claude conversations as an artifact. One requirement applies: the project must have an `index.html` in its root directory.